**Briefing: two engineering bets on Claude, from Delivery Hero and Doctolib**

The Code with Claude event in London included a session titled "Building AI-native at enterprise scale: monday.com, Doctolib and Delivery Hero." Its published description calls the three participants some of Europe's fastest-scaling tech companies and says that each placed a different bet on Claude. Two of those bets, Delivery Hero's and Doctolib's, concern engineering work, and they are covered here.

**Delivery Hero.** The company built an autonomous agent on Claude. At the time the session description was written, that agent was merging more than 100 PRs a day. A PR, or pull request, is a proposed code change, and merging it means accepting the change into the codebase. The daily figure is the one given in the session description.

**Doctolib.** The description says that Doctolib governs Claude Code across its entire healthcare engineering organization. The point stressed for Doctolib is reach: the governance covers the whole engineering group rather than a single team.

The two accounts emphasize different things. Delivery Hero's is summed up by the output of an agent that works autonomously, while Doctolib's is summed up by organization-wide governance of Claude Code.

**What the session covered.** The description promised three topics: what the companies built, where it broke, and how they stay ahead of a model that changes every few months. The session's page on claude.com offers a recording.